**Is an IPv4 rule for session traffic enough? And can I keep a DNS resolver on localhost?**

*I'm writing the outbound rules for self-hosted Claude Code runners that use the self-hosted Agent Proxy.*

No on both counts. The runner egress rule, the outbound network rule that limits the runner's user to the proxy's address and port, has to cover IPv4, IPv6, and the runner itself. Limit inbound connections to the runner as well.

Loopback is allowed, with a limit. Don't allow a local DNS resolver, and don't allow any other local service that forwards traffic. For name resolution, give the runner a hosts entry for the proxy's host. The Agent Proxy is in public beta.